Which documents, what data, and what kind of stuff? Those questions stay open when an Agent Skill introduces itself with `Helps with documents`, `Processes data` or `Does stuff with files`. Claude needs enough detail to determine when a Skill should be selected, and such phrases leave out both the concrete capabilities and the situations for use. Compare "Analyze Excel spreadsheets, create pivot tables, generate charts", which names real operations. The three short phrases are vague descriptions, and the `description` field of `SKILL.md` should not be written that way.